Anthropic's Enterprise AI Transformation Guide for Life Sciences recommends structured feedback sessions during Days 31–60 of its 90-day pilot roadmap. The sessions capture what users route around, what surprises them and what they would protect if the tool disappeared tomorrow. For the same period, the guide advises building the validation record as the pilot runs, collecting audit trails, review evidence and change documentation at the time rather than reconstructing them later.